Dispatchers at a towing service ask Claude about truck locations around the clock, so the owner wants the upcoming update to avoid any interruption on the single machine involved. The parent company runs similar software on a cluster and tends to lose track of what it deployed.

Both are at the "apply the change" step of an MCP tunnel upgrade in Claude Enterprise, after verifying and preparing the release.

The towing service's single Docker Compose host can keep serving if the admin follows the procedure for applying the change with no gap. Otherwise, the regular procedure for applying a change is used.

On Kubernetes, the parent company applies the new release's chart version and digest and records both, since later changes need them. Each team finishes by testing its tunnel with a tool call.